**One token script for many downloads**

Ingrid, a build engineer, is tired of maintaining a separate token script per plugin, each with a URL hard-coded inside. She would like one script that knows what it is being called for.

Claude Code passes that context to a `headersHelper` command (v2.1.238 or later) through environment variables, which depend on where the command is set:

| Command set on | Variables |
| :- | :- |
| A marketplace `url` source | `CLAUDE_CODE_MARKETPLACE_URL`, `CLAUDE_CODE_MARKETPLACE_NAME` |
| A plugin entry in `marketplace.json` | `CLAUDE_CODE_PLUGIN_NAME`, `CLAUDE_CODE_PLUGIN_ARCHIVE_URL` |

Ingrid's shared script for plugin entries can read `CLAUDE_CODE_PLUGIN_ARCHIVE_URL` to request the right token. A script on a `url` source must cope with one gap: on the first fetch after a user adds a marketplace by URL, `CLAUDE_CODE_MARKETPLACE_NAME` is unset, because Claude Code learns the name from that very fetch.